**Decision guide: new breakout or new tool category?**

Maintainers can extend anthropics/agent-sdk-workshop, the hands-on workshop for the Claude Agent SDK in Python, in two ways. The choice depends on what is missing.

**Add a breakout when the scenario is missing.** A breakout is an exercise where attendees assemble an agent for a use case from pre-built parts. Work begins with a copy of `extend/_template/` placed at `02-breakouts/your-name/`. That copy is the first of six ordered steps. The other five are writing mock data JSON, filling in `config.py`, designing an edge case, writing the README, and adding the breakout to the table in `02-breakouts/README.md`. The agent's starting setup lives in `config.py`, where the maintainer supplies `TOOL_CATEGORIES`, `SUBAGENTS` and `SYSTEM_PROMPT`.

**Add a tool category when the capability is missing.** A tool category is a group of tools in the shared library, and the edit happens in `02-breakouts/_shared/tool_library.py`. First, write the tools as async functions decorated with `@tool`. Second, bundle those functions into a server:

```python
my_server = create_sdk_mcp_server(name="...", tools=[...])
```

Third, add an entry to the `TOOL_CATALOG` dict, which sits at the bottom of the same file.

| Need | Where the work starts | Steps |
|---|---|---|
| A new use case for attendees | `extend/_template/` | Six |
| New tools in the shared library | `02-breakouts/_shared/tool_library.py` | Three |

A use case that the existing tools cannot serve calls for both jobs.